# Lab exercise: two Python helpers for inspecting an agent

**Background.** A multiagent session in Claude Managed Agents (beta) places every agent in a separate session thread. The primary thread, meaning the session-level event stream, receives critical events by proxy and nothing close to the full record. When you need to know how a particular agent reasoned or which tools it called, you go to that agent's thread.

**Task.** Using the Python SDK, and given `client`, `session` and `thread`, write (a) a function that prints a timeline of everything the thread has done so far and (b) a function that prints the agent's text live until the agent stops to await input.

**Solution (a).**

```python
def timeline(client, session, thread):
    for event in client.beta.sessions.threads.events.list(
        thread.id,
        session_id=session.id,
    ):
        print(f"[{event.type}] {event.processed_at}")
```

**Solution (b).**

```python
def follow(client, session, thread):
    with client.beta.sessions.threads.events.stream(
        thread.id,
        session_id=session.id,
    ) as stream:
        for event in stream:
            match event.type:
                case "agent.message":
                    for block in event.content:
                        if block.type == "text":
                            print(block.text, end="")
                case "session.thread_status_idle":
                    break
```

**Points to check in your own answer.**

- The thread ID goes first, by position, and the session ID follows as the `session_id` keyword. The two methods share this shape.
- `stream` is used as a context manager in a `with` block, whereas `list` is iterated directly.
- An `agent.message` holds a sequence of blocks in `content`, and `text` is read only from blocks of type `"text"`.
- `session.thread_status_idle` is the exit condition, because it means the thread's agent is awaiting input.
- `follow` prints nothing that happened before it connected, as thread streams do not replay. Use `timeline` for the past.